Claude skills, the reusable workflows that teach Claude a task, come either pre-built or custom. Anthropic has pre-built skills for PDF, Word, Excel and PowerPoint creation, and firms can also build their own. Simple skills are written in Markdown with no code, while more advanced ones can include executable scripts. In both cases, Anthropic's legal industry guide says, skills are uploaded in Claude.ai settings, Claude Code or the API.